A weekly memo from the Research Desk, Anthropic's equity research workshop sample for Claude Managed Agents, ends up in two files and in the agent's reply. One copy goes into the desk memory at `/memos/<today>-weekly.md`, another into the session outputs at `/mnt/session/outputs/weekly-memo.md`, and the agent then answers with the memo as its final reply. These destinations are set by `research-desk/prompts/memo_task.md` in the GitHub repository anthropics/cwc-workshops.